A Claude Code session can fail to get its organization's policies and managed settings at startup in two ways, and the TypeScript Agent SDK (v0.3.293 or later) distinguishes them in the result's `startup_failure_reason` field. Anthropic may decline to supply them for the sign-in, as when it has expired, has been revoked, or the organization doesn't allow Claude Code for the account; that is `org_config_refused`. Or the session needs them before it can start and loading fails, as with a network failure or an Anthropic server error; that is `org_config_required_unavailable`.